**An hour at most: how long a rule change can go unnoticed**

If an administrator changes an agent's rule at 10:00, a session that got its token at 9:50 may not reflect the change for a while. The cause is token reuse: self-hosted Claude Managed Agents servers hold on to a session's token until it is close to expiring, never longer than an hour. Revoking that token is no sure fix, since revoked tokens can be accepted until they expire. This behavior belongs to workload authorization grants, the beta feature that gets each agent an OAuth access token for a protected MCP server.